**Wanting a say in how an agent's notes are synced**

A developer is building a research assistant for a gardening magazine. The agent keeps notes across sessions in a memory store, and it runs on the magazine's own server through Claude Managed Agents self-hosted sandboxes (beta). He started with the `ant` CLI worker, the process that claims sessions, and now he wants to adjust how those notes get synced.

Memory stores work with both kinds of worker, so his current setup is a supported one. The difference lies in sync control. The `ant` CLI worker uses default sync settings. The SDK workers, available in Python, TypeScript, and Go, offer configurable sync.

If the defaults serve the magazine well, he has no memory-related reason to leave the CLI. To configure sync, he moves to an SDK worker. In Python, that is `EnvironmentWorker` from `anthropic.lib.environments`.